Step 2 of the Intake & Assessment subskill, "Parallel MCP Validation", belongs to the Prior Authorization Review Skill in anthropics/healthcare. It tells Claude to execute three checks in parallel for efficiency: the NPI lookup that verifies the provider, the ICD-10 validation of diagnosis codes, and the CMS coverage policy search. A status message is displayed before each connector call and another after it succeeds, for example "Validating diagnosis codes via ICD-10 MCP Connector..." followed by "ICD-10 MCP Connector completed successfully - [N] codes validated".